**Q: I sync Claude Academy enrollments into our own database nightly. Is it safe to assume that once a record appears in the API, it stays there for good?**

No. An Academy Enrollment (one member's progress in one Claude Academy course) can drop out of the results of the Claude API's beta List Academy Enrollments endpoint, `GET /v1/organizations/academy/enrollments`, and you get no notice when it does. Two examples are a member leaving the organization and a member deleting their Claude Academy data.

Design the sync so that an enrollment `id` seen last night may be absent tonight without breaking anything. The list covers only current members' enrollments that count toward the organization. The endpoint is limited to Claude Enterprise organizations, excluding those with HIPAA readiness enabled, and is unavailable to Claude Platform (Claude Console) organizations.